An IT administrator named Rahul is reviewing a research connector for his company's marketing department. He wants to see which of its tools deal with automations and which deal with interview conversations.

The connector is Perspective AI, which gives Claude control of AI-moderated customer interview studies. Its Claude marketplace listing includes five automation tools and three tools with the `conversations_` prefix:

```
automation_create
automation_delete
automation_list
automation_test
automation_update

conversations_data_analysis
conversations_explorer
conversations_search
```

The listing's description gives Rahul context for both groups. Claude can send results to Slack, HubSpot, Gmail or a webhook through automations the user sets up, and it can permanently delete automations. While a study runs, Claude can also search across every conversation and run aggregate analysis without exporting anything.